**A `null` or missing mismatch setting, model by model**

A `null` value for `thinking.block_binding.prefix_mismatch_behavior` (Claude API beta header `thinking-binding-controls-2026-08-01`) works like omitting it: the receiving model determines the result when a thinking block fails the prefix check on `system`, `tools`, and earlier messages.

- **400 error:** Claude Fable 5.2, Claude Mythos 5.2, Claude Mythos 5.1, Claude Opus 5.6, Claude Sonnet 5.6
- **Either a 400 error or no error:** Claude Fable 5.1, Claude Opus 5.5, Claude Sonnet 5.5, Claude Haiku 5.5

Message Batches API items that leave it unset are an exception. They get no error, and the API can drop the failing blocks.